**Q: What are the Go signatures for listing user profiles and deleting one?**

Both are beta methods on `client.Beta.UserProfiles` in the Anthropic Go SDK. `List` accepts a `context.Context` and `anthropic.BetaUserProfileListParams`, performs GET /v1/user_profiles, and gives back a page typed `*pagination.PageCursor[anthropic.BetaUserProfile]` plus an `error`. `Delete` adds the profile's ID: it accepts the context, a `userProfileID` string and `anthropic.BetaUserProfileDeleteParams`, performs DELETE /v1/user_profiles/{user_profile_id}, and gives back `*anthropic.BetaDeletedUserProfile` plus an `error`. The deletion result is its own type, distinct from the `anthropic.BetaUserProfile` items in the list.

```go
page, err := client.Beta.UserProfiles.List(ctx, anthropic.BetaUserProfileListParams{})
if err != nil {
	return err
}

deleted, err := client.Beta.UserProfiles.Delete(ctx, userProfileID, anthropic.BetaUserProfileDeleteParams{})
if err != nil {
	return err
}
_, _ = page, deleted
```